An LL.M. student trained abroad is struggling with a long, dense appellate opinion. He has the full text on his laptop and wants to see exactly where the judges state their decision and their reasons.

He can paste the text into the case-brief skill of the law-student plugin in anthropics/claude-for-legal. With the opinion pasted, the skill can extract the court's own language verbatim into the Facts, Holding and Reasoning slots of the brief. This is available in both of its modes, the stricter drill-me and the softer explain-to-me. The skill otherwise follows a hard rule against writing briefs for students, but it regards quoting the court as pointing at what the case says, which is different from writing for him.